The internal-use limit on end-customer zero data retention (ZDR) concerns end customers, meaning your company's customers, who serve Claude to customers of their own. For such an end customer, ZDR can cover internal use only. A related rule governs end customers who aren't eligible: on the models your terms cover, their requests keep standard data retention. You hold those requests in a group apart from eligible traffic, and using one workspace for each group is one way to do it.